Owner accounts (Owner or Primary Owner) in Claude Enterprise can create an MCP tunnel's connect token and its setup token, so an attacker with an Owner's claude.ai session needs nothing more to impersonate your proxy. Anthropic's content delivery network (CDN), if compromised, can steal that session or take both tokens in transit. The tunnel's TLS session wouldn't keep the compromised CDN from adding its own certificate authority (CA) and receiving your requests.